A junior analyst supporting a senior advisor notices that market research sometimes gets requested right away during meeting prep and sometimes later, and he wants to understand the timing. In the `/pre-meeting` skill of Anthropic's Claude for Financial Advisors plugin, the research platform, numbered source 9, is handled as a `research-read` dispatch, unlike the other systems, which get `source-extract` dispatches.

Its timing depends on where the topic came from. For a topic the advisor named, the research read goes out in the same message as the main data pull. If Claude is still waiting for the advisor to say which of two overlapping systems is the book of record, the research read waits for that answer and leaves with the overlapping reads. For a topic that the pull itself turned up, it goes out once the pull is back.